# Ending a subscription in the MCP Events extension

SEP-3415 (created 2026-10-05, status Final) gives the Model Context Protocol three ways to deliver events, and each ends differently. A poll subscription is implicit, so the client unsubscribes by ceasing to call `events/poll`. A push subscription lasts as long as its `events/stream` request, so the client closes or cancels that request. Webhook delivery is the only mode that uses the `events/unsubscribe` method.

Even for webhooks the call is optional for correctness. A webhook subscription normally has a TTL that the client renews, and it expires once refreshing stops. `events/unsubscribe` is eager cleanup: it halts deliveries at once and frees server resources without waiting for expiry. The exception is a no-expiry subscription, which never lapses, leaving this method as its sole client-initiated cleanup. A server that grants no expiry still MUST NOT count on receiving the call.

```jsonc
{
  "jsonrpc": "2.0",
  "method": "events/unsubscribe",
  "id": 3,
  "params": {
    "name": "incident.created",
    "arguments": { "severity": "P1" },
    "delivery": { "url": "https://proxy.example.com/hooks/client123" },
  },
}
```

The server locates the subscription with the key that `events/subscribe` uses: `(principal, delivery.url, name, arguments)`. Three parts travel in `params`, as above. The fourth, `principal`, is the authorized identity and is supplied by the authorization layer. The derived subscription `id` is not accepted as input; the `"id": 3` in the example is just the JSON-RPC request identifier. The response is an empty `Result`.